Microsoft Foundry (hosted on Anthropic) makes Claude's web fetch tool, which retrieves webpages and PDF documents, available through the Messages API on all models and in all four versions: `web_fetch_20250910`, `web_fetch_20260209`, `web_fetch_20260309` and `web_fetch_20260318`. Foundry deployments hosted on Azure differ, being limited to `web_fetch_20250910`. Dynamic filtering, in which Claude writes and runs code to filter fetched content, has its own model condition: it is available with Claude 4.6 and later models and Claude Mythos Preview.